**Q: We give different teams different Claude Code managed settings. What connects a group to its profile, what about people in no group, and is a change to that logged?**

Group-based managed settings in Claude Code rely on an assignment list. That list is a ranked mapping of user groups to settings profiles. It can also name an optional catch-all profile, which is meant for users who belong to none of the listed groups.

Whenever the organization's assignment list is replaced, the Claude Compliance API records `org_claude_code_managed_settings_assignments_updated`. The activity covers both parts of the list, the ranked group mapping and the catch-all profile. You can retrieve it from `GET /v1/compliance/activities` by putting that name in the `activity_types[]` query parameter.